An under-constrained research project, as the Parameter Fixation Strategy skill in Anthropic's bio-research plugin describes it, has too few fixed parameters or only vague ones. Its warning signs are a statement that is incredibly broad ("impactful work in..."), feeling paralyzed about where to start, avoiding commitment because the options are infinite, and having no clear next experimental step.